**`ai-readiness` in the anthropics/financial-services private-equity plugin: if I pass no argument, it asks me what to scan, right?**

Right. The `ai-readiness` command, which scans a portfolio for the highest-leverage AI opportunities, accepts either a path to a folder of quarterly materials or a list of company names. Its argument hint reads:

```
argument-hint: "[path to quarterly materials folder, or company names]"
```

When you supply a folder or a company list, the command instructs Claude to use it. With neither one provided, Claude is told to ask which companies to include and to request their latest quarterly materials.